**What the RBAC Group list entries contain**

`GET /v1/organizations/claude_code/managed_settings/rbac_groups`, part of the beta Claude Code Managed Settings API for Claude Enterprise organizations, returns summaries. Each entry identifies an RBAC Group by `rbac_group_id`, reports its state in `rbac_group_status`, and gives two timestamps, `created_at` and `updated_at`. The Claude Code managed settings assigned to the group are not part of the entry, so the response shows that a group has settings without showing what they are.